A warehouse-shift scheduling tool was prototyped with signed tokens to prove its identity during login with Claude accounts, but the team is switching to a plain secret. The developer asks where the secret goes: in a header, or next to the existing fields? For signing in with Claude (beta), a confidential client, meaning an app with a back end, sends its secret in the request body as `client_secret`. That field takes the place of `client_assertion_type` and `client_assertion`, the two fields used for the signed JWT method, so the developer removes both. The header route is closed, because HTTP Basic authentication isn't supported. If the team's OAuth library puts credentials in a Basic header, it needs to be configured to use the body. The secret itself comes from the app's **Client authentication** tab in the Claude Console.